A dynamic workflow, in Claude Managed Agents, is a way for an agent to spread a large task over many agents and organize their work into phases. The work executes as a background workflow run. The feature fits tasks of high volume, with hundreds of documents to go through or many sources to cover. It is configured through the `workflows` entry of the agent's `multiagent` setting, and its runs are reported through `workflow_run.*` events.